**Q: Funny thing: I added sample replies to my prompt, and now Claude gives customers brewing tips that nobody asked for. I never told it to do that! What's going on?**

Check whether your sample replies all end with a brewing tip. Claude can copy anything that the examples in a prompt have in common, whether you intended the pattern or not.

Often that works in your favor. If every example reply in your Claude Platform prompt is short, Claude's replies come out short too. The same copying applies to accidental patterns, so a tip at the end of every example might lead Claude to offer one to a customer who didn't ask. Take the repeated tip out of your examples.